Claude Sheets, the spreadsheet beta that Anthropic announced on November 10, 2026, is available on all paid Claude plans and works on web, desktop and mobile. Its default state depends on the plan. Team plans have it on by default. Enterprise plans have it off until an admin turns it on in Organization settings > Artifacts.